**So in the "closing the loop" play, Claude watches the production metrics and decides when something looks abnormal?**

It doesn't. In that play from Anthropic's AI-native SDLC playbook (August 2026), detection stays entirely deterministic, with no model involved, and Claude is invoked only after a band is breached. The service owner or platform engineer picks one metric with a stable rolling baseline, such as CI test failure rate, post-deploy 5xx rate, or PR cycle time. They then write a detection script, typically computing the mean and standard deviation over a rolling window with Western Electric or similar rules, so that the bands catch slow drift as well as spikes. The script is version controlled and unit tested.